Questions like "How active have I been this week?" can be answered by Claude on Android with insights on fitness patterns, progress toward goals and trends drawn as native charts. These insights are not medical guidance: Claude isn't a medical device, and a licensed professional should always be consulted. For US users on Pro, Max or Ultra plans running Android 14 or later, this beta feature draws its data from Health Connect, the Android platform that centralizes health and fitness information.